**`CLAUDE_CODE_MCP_AUTO_BACKGROUND_MS`**

`CLAUDE_CODE_MCP_AUTO_BACKGROUND_MS` controls the automatic backgrounding of MCP tool calls that Claude Code introduced in version 2.1.212 (July 17, 2026). With that release, a call to an MCP tool that ran longer than 2 minutes moved to the background by itself so that the session stayed usable. The variable could either configure that threshold or disable the behavior.